**Worked Example: Prompting Claude Code One Step at a Time**

This walkthrough arranges sample prompts from Anthropic's article "How to scale agentic coding across your engineering organization" to show four habits for working with an agentic coding tool, meaning a tool that plans and performs multi-step coding tasks. Claude Code is Anthropic's tool of this kind.

**Splitting a large job.** A developer needs a database, a product catalog and a shopping cart. Anthropic recommends breaking complex work like this into sequential prompts, each with one clear objective:

1. "Create the database schema"
2. "implement product catalog API"
3. "add shopping cart functionality"

**Growing a single feature.** For a login screen, the developer starts simple and refines in rounds. The first prompt is "Create a basic user login form," the second is "add input validation," and the third is "implement password strength requirements." According to Anthropic, this tends to work better than specifying everything at once.

**Correcting the output.** Suppose that the validation code comes back weaker than the developer wanted. A reply of "fix the validation" does not say what is wrong. Anthropic's better version names the fault and the remedy: "The error handling is too generic—add specific validation for email format and password length."

**Building on earlier work.** When a new step depends on a previous one, Anthropic advises naming the earlier piece explicitly. If authentication middleware was written earlier and permissions come next, the developer writes: "Using the authentication middleware from earlier, now add role-based permissions."